**`client.files.download(file_id=file_id)` and the guard around it**

`client.files.download(file_id=file_id)` is the Claude Python SDK call that downloads a file generated by an Agent Skill through the Files API. The object it returns has a `write_to_file(output_path)` method that saves the file to disk. In Anthropic's example, `file_id` is initialized to `None` before the Messages API response is searched, and the download sits inside `if file_id:`. With `client` as a configured SDK client and `output_path` as the destination:

```python
if file_id:
    file_content = client.files.download(file_id=file_id)
    file_content.write_to_file(output_path)
```